# Batch tools in Claude computer use

Anthropic's updated reference implementation for Claude computer use adds two tools beside the standard computer and browser tools: `computer_batch` and `browser_batch`. Each takes a list of sub-actions and carries them all out in one tool call. A click, some typing and a key press, which would otherwise take three separate turns, can be emitted as a single `computer_batch` call.

The gain, according to Anthropic, is efficiency. A workflow made of N mechanical actions costs one round trip rather than N, and over a long-horizon task that meaningfully lowers wall-clock time and output token spend.

The cost is compounding error. Suppose the second action depends on visual state that the first action was supposed to change, and the first action misses. The remainder of the batch then proceeds on stale assumptions, and the agent can drift without ever receiving a screenshot of what the screen really shows.

Anthropic's recommendation follows from that risk. Batching fits sub-actions that are self-contained and independent of each other's visual outcomes: filling several fields in a form, chaining keyboard shortcuts, or scrolling and clicking a known target. Anthropic would avoid it during exploratory navigation, in error-recovery sequences, and in any workflow where "if action 1 fails I need to re-plan" is a real state.

Batch tools do not force a choice between tool sets. They are the developer's own custom definitions, so they stack cleanly with the standard computer or browser tools. Anthropic advises keeping both available and letting the model choose.

In its May 13, 2026 article "Best practices for computer and browser use with Claude", Anthropic listed batch tools, along with the advisor tool, among experimental settings. These were techniques it had been testing that showed promise but were not yet blanket recommendations, each trading complexity or cost for a potential lift on specific kinds of workloads. Anthropic expected the guidance to evolve quickly.